Ingrid repairs a specialized kind of industrial oven, and very few businesses near her own one. She worries that a lead list will be stuffed with irrelevant names to look complete. The lead-finder skill in Anthropic's Small Business plugin normally targets 40 to 60 companies, but it makes an exception when the customer profile is genuinely narrow. Its example is that if only 12 companies exist, Claude should deliver 12 and say so. "A short honest list is fine," the skill states. It warns that padding with poor fits to hit a number destroys the ranking, which it calls the entire value of the deliverable. If Ingrid's market holds only a dozen matches, she gets those dozen and a plain statement that no more exist.